Suppose a developer already has a finished report of the right quality but has never written down grading criteria for it. One route is to ask Claude to analyze that known-good artifact and then convert the analysis into a list of criteria. In Claude Managed Agents (beta), that list becomes the `rubric` sent with `user.define_outcome`, the event that defines what "done" means for a session's deliverable.